**`<img>` for model-written SVG**

The `<img>` element is the only way model-written SVG is shown on a custom eval or hillclimb page, an extra HTML view built beside the report builder's `report.html` with the `claude-api` skill. The SVG is not pasted into the page as markup, since model output is treated as data. These pages use a Content-Security-Policy with `img-src data:`, so images are inlined as `data:` URIs.

```html
<img src="data:image/svg+xml;base64,...">
```